Evals, as Anthropic's guide "The AI investment firm" uses the term, are scored tests built from a team's real work that measure an agent against a human baseline or a desired output. The guide says they tell an investment firm when an agent can be trusted with more and which model should run a task. It adds that when a new model comes out, the same evals show whether that model is ready to adopt.